Spotify's first attempts to migrate code with large language models (LLMs) "didn't work all that well," in the words of Niklas Gustavsson, its Chief Architect and VP of Engineering. The company tried them about as soon as early LLMs arrived, a period he placed before Claude, in the "early GPT days." He gave two causes in an Office Hours interview with Boris Cherny. The models of that time weren't good enough, and Spotify's method was very naive: it put the code in front of the model and tried to get the change made in one shot.